Hebbia's platform, which uses Claude for document analysis, handles massive document sets in parallel. Divya Mehta, Product Manager at Hebbia, described the effect in Anthropic's case study of the company: "running 700 rows is actually not that different than running 10." The case study adds that speed is paramount for Hebbia's customers and that the company is constantly innovating to deliver faster results.